Projected tokens that rotate on disk stay usable with Workload Identity Federation on Claude Platform because the Anthropic SDK rereads the JWT file at each token exchange. The path to that file, such as `/var/run/secrets/anthropic.com/token`, goes in `ANTHROPIC_IDENTITY_TOKEN_FILE`. Some platforms write no file and inject the identity provider's JWT straight into the environment as a string like `eyJhbGciOiJSUzI1NiIs...`. For those, the literal value belongs in `ANTHROPIC_IDENTITY_TOKEN`.